Transient network errors on MCP connections are retried by Claude Code in two different ways. OAuth discovery and token requests get one retry, whereas the capability discovery calls `tools/list`, `prompts/list` and `resources/list` are retried using a short backoff. Where the environment is headless, no browser popup is opened for OAuth and the paste-the-URL prompt appears directly. All of these changes shipped in Claude Code 2.1.191.